**An oversized screenshot is rejected**

A validation error on a large `tool_result` image in a Claude computer use loop means the picture is beyond what the model accepts. Both full screenshots and zoom images are subject to this check, and no automatic downscaling takes place. Shrink the image in your own code first, and hold on to the scale factor, because the returned coordinates refer to the resized screenshot and must be mapped back to the real display. This reject-instead-of-resize behavior belongs to the `computer_toolset_20260801` toolset.